**Q: Our Claude Code self-hosted runners use `--defer-shutdown-max-min` and `--drain-wait-sec 120`. How long after the deferral ends before leftover sessions are forced off?**

With those flags, the drain of leftover sessions begins 135 seconds after the deferral ends. That window is the post-release grace, which starts when the `n` minutes of `--defer-shutdown-max-min <n>` run out. It lasts 75 seconds at defaults. If `--drain-wait-sec` is above 60 seconds, it is `--drain-wait-sec` plus 15 seconds instead, so 120 becomes 135.

When the grace ends, the runner drains (gracefully shuts down) whatever sessions it still holds, and the control plane requeues each drained session to another runner right away. Deferred shutdown needs Claude Code v2.1.238 or later, and self-hosted environments are in public beta on Team and Enterprise plans.